A bakery owner is using Claude to think through opening a second shop. She remembers tips about spotting slanted AI answers but filed them under politics, so she takes the first encouraging response at face value.

Anthropic notes that the tactics for seeing all sides of an issue are helpful far beyond political conversation, and that it is always a good idea to apply a discerning eye to all conversations with AI. Each tactic carries over to her decision. She can push back if the answer feels one-sided, ask for a more nuanced and balanced approach, and tell Claude she wants an honest discussion. She can ask it to gather evidence and examine the links herself. She can also put the question from different angles, asking why expansion could succeed and then why it could fail.